**I created a new org in Claude for Government and it shows in the list, but nobody is landing in it. Some of the intended people are already in another org. What now?**

Creating the organization doesn't put anyone in it. Before people can use a new Claude for Government organization, a tenant administrator adds a routing rule on the Identity and access page. The rule places the right people in the new organization when they sign in or are provisioned.

Your existing users are covered too, because a routing rule can move people who are currently in another organization. Since a user belongs to only one organization at a time, being moved means leaving the old one. The new organization also needs seats.